Cancel and archive, two operations on a Claude Managed Agents dream, are both idempotent when repeated. Canceling a dream whose status is already `canceled` is a no-op, and so is archiving a dream that is already archived. Cancel has a limit, however: on a dream that is `completed` or `failed`, it returns 400. Dreams are in research preview on the Claude API, where they run asynchronously to reorganize an agent's memory store with the help of past session transcripts.